A corporate trainer tries to turn the behavior rates in Anthropic's AI Fluency Index (February 2026) into a pie chart and finds that they cannot be treated as slices of one whole. The reason is in the study's design. Anthropic ran 11 separate binary classifiers, one for each behavioral indicator, meaning each observable sign of skilled collaboration with AI. Every classifier gave its own present-or-absent verdict on each Claude.ai conversation, so a single conversation could show several indicators. One chat might count both for iteration and refinement and for questioning Claude's reasoning. The trainer should therefore present each rate on its own, for example as separate bars. A caveat belongs on the slide too: present-or-absent labels likely miss nuance such as partial demonstrations of a behavior or overlapping signals between behaviors.